A Claude Enterprise custom role may set a connector tool to "Always allow" and its members can still end up at "Always ask" or "Blocked." That happens when a stricter limit exists for the whole organization, because the tighter of the two settings always takes effect. Roles are able to restrict further but never to loosen it. The limit is the organization-wide tool policy, configured tool by tool for each connector under Organization settings > Connectors.